How to add a workspace to a service account and then list its workspaces

This procedure uses the service account Workspaces endpoints from the Claude API's beta API reference.

Step 1: Get the right credential. These endpoints require an OAuth access token with the `org:admin` scope. One way to obtain it is to run this command:

```
ant auth login --scope org:admin
```

The other way is through a workload identity federation (WIF) rule. Do not reach for an Admin API key, because neither endpoint below accepts one.

Step 2: Call Add Workspace To Service Account. Send a `POST` to the following path, replacing `{service_account_id}` with the ID of the service account you are working on:

```
POST /v1/organizations/service_accounts/{service_account_id}/workspaces
```

Step 3: Call List Workspaces For Service Account. Keep the path exactly as it was in step 2 and change the method to `GET`:

```
GET /v1/organizations/service_accounts/{service_account_id}/workspaces
```

The credential rule from step 1 covers this call as well: listing requires an `org:admin` OAuth access token, just as adding does. Only one placeholder has to be filled in for either request, since neither path contains a workspace ID. The method alone decides whether the Claude API adds a workspace or lists them.